During a design review, a team lead raises an objection: perhaps the test simply likes small binder-style proteins, whatever they were made to bind. He asks for a comparison against real small binders aimed at something else.

The binder-gauntlet skill in anthropics/life-sciences, which designs miniprotein binders, covers this in its PD-L1 sample with "format-matched" negative controls, binders made for other receptors. There are two. One is Neoleukin-2/15, a published de novo miniprotein that binds an unrelated human cytokine receptor, taken from the Neoleukin-2/15 chain of PDB 6DG6. The other is an affibody against another, unrelated human receptor, taken from the affibody chain of PDB 3MZW. The sample's `fetch-sample.sh` places `6DG6.cif` and `3MZW.cif` in `controls/`. Since controls go through exactly the screen used for the designs, the lead can compare their results against PD-L1 with those of the new designs.